**New to Anthropic's Cyber Defender Program. How do I know whether our product counts as "defensive" or "offensive"?**

The access tier decides it, and your Offering Approval states that tier. Under the Anthropic Cyber Defender Program Requirements (version 1.0, effective November 16, 2026), a Defensive Constrained Offering makes a Program Model available at the Defense Access tier. An Offensive Constrained Offering makes a Program Model available above that tier, at Red Team Access or Specialized Access.

The label matters because Offensive Constrained Offerings carry additional requirements that depend on the product. Anthropic provides those in writing before it issues an Offering Approval, and you must both meet and maintain them.